**Troubleshooting multi-agent systems: symptoms and causes**

Each symptom below matches a limitation that Anthropic identifies in "Multi-agent coordination patterns: Five approaches and when to use them."

*The checking agent approves everything.* This appears in generator-verifier systems, where a verifier evaluates a generator's output. A verifier asked only whether the output is good, with no further criteria, will rubber-stamp it. Anthropic says teams most often fail by building the loop without defining verification, which yields an illusion of quality control that it terms the "early victory problem."

*Important details disappear between agents.* In orchestrator-subagent systems, a lead agent delegates to subagents, and any finding relevant to a sibling must pass back through that lead. If a security subagent discovers an authentication flaw that bears on an architecture analysis, the orchestrator has to notice the dependency and forward the information. Several such handoffs often lose critical details or summarize them away.

*Token costs rose but speed did not.* Orchestrator-subagent systems execute subagents sequentially unless explicitly parallelized, so they can pay multi-agent token costs and gain no speed.

*Workers produce conflicting outputs.* Agent teams consist of autonomous workers, called teammates, under a coordinator, and the pattern's critical requirement is independent subtasks. Because teammates can't easily share intermediate findings, neither of two teammates is aware when one's work affects the other's.

*It is unclear whether the job is finished.* Teammates work for variable durations, so completion is harder to detect. The coordinator must handle partial completion, for instance when one teammate is done in two minutes and another needs twenty.